**Cross-document due diligence with Claude Opus 5.5**

Evaluating a biotech company means judging a drug's science and the company's finances together. Claude Opus 5.5 can take a company's SEC filings, clinical trial protocol and patent documents at the same time, assess the science, model the financials and reason through the ways one document depends on another.

Reading the set as a whole lets Opus 5.5 notice disagreements between documents. A risk factor in the 10-K (the annual report) may be inconsistent with the revenue assumptions in the 10-Q (the quarterly report). A regulatory requirement that management has not disclosed may move the timeline.

Because Opus 5.5 keeps the scientific and financial material in context together, it can also follow a change in one domain into the other. A user can ask what happens if a Phase III trial narrowly misses its superiority endpoint, whether management pivots to non-inferiority, and how that choice runs through the timeline, the cash runway and the valuation.

From one upload of filings, protocol and patents, Claude can produce four outputs:

- an integrated research memo
- a downloadable financial model
- an interactive scenario dashboard
- a patent cliff timeline, which maps patent expirations against cash runway and projected revenue

These outputs carry a limit. Claude is a research tool and not a financial advisor. Its projections reflect the documents and assumptions that the user supplies, and they may not match actual outcomes. A qualified financial professional should be consulted before any investment decision.